**Last quarter we found the best effort level for our Claude API workload. Can that value stay fixed while I try other models for lower latency?**

Holding it fixed would hide options. When you weigh many latency changes against each other on an eval, model, effort level and thinking setting form one space. Each combination of the three is a configuration, and the configurations are what you compare.

The reason is that the settings interact. A larger Claude model at lower effort can beat a smaller one at higher effort on both axes, and the reverse can happen too. An effort level tuned for one model therefore doesn't settle the right level for another. Sweep the three together and let the eval rank whole configurations.